**Q: My column is 97% filled in. I assume `/explore-data` rates that as green?**

No, 97% non-null is Yellow. The `/explore-data` skill, from the data analyst plugin in Anthropic's knowledge-work-plugins repository, gives each column a completeness score based on the share of its values that are non-null, and Green requires more than 99%. The four ratings are:

- **Complete** (>99% non-null): Green.
- **Mostly complete** (95-99%): Yellow, which means investigating the nulls.
- **Incomplete** (80-95%): Orange, which means understanding why the values are missing and whether it matters.
- **Sparse** (<80%): Red, and the column may not be usable without imputation, meaning filling in the missing values.

Your column falls under Mostly complete, so the skill's guidance is to investigate its nulls.